A manufacturing engineer finds an old process sheet with a blank revision field and asks whether it can be assumed to fit the latest drawing. In the claude-for-manufacturing plugin's consolidated dataset it cannot. On the `routings` tab, `part_revision` is the revision a routing was written for, and null does not mean "current". Such a routing is reported as revision-unknown and is never assumed to match the drawing. A second column, `routing_mismatch`, records two other problems. It reads `no_matching_part` when the routing's part is absent from the item master, which is mismatch class 1. It reads `revision_mismatch` when the routing belongs to a revision other than the one being quoted or held as current, which is class 4 and has no automatic fix. When neither applies, the column is null.